**Update Bundle Repositories stores nothing when one entry fails**

One refused entry makes Update Bundle Repositories discard the whole request, so the Claude Tag Bundle keeps its previous lists. Two overlap rules apply. First, `repositories` (write access) can't contain `owner/*` together with a repository of that owner, where `owner/*` means every repository that the GitHub App reaches in that GitHub organization. Second, `read_only_repositories` can't name a repository that the write access list covers in the same request. The request is part of the Claude Tag API, a beta offered only to Claude Enterprise organizations.